**Q: Setting up managed auth for a Claude connector. Can I tick just Admins and leave regular Users out?**

Not with the built-in roles. On the Roles step of the Managed authorization setup, which is how admins on Team and Enterprise plans turn on Enterprise-managed auth for a connector, you select who gets the connector automatically. Your organization's built-in roles appear together as one option, "User, Admin, Owner, Primary owner," and are selected as a group. Custom roles work differently: each one is selected individually. To give the connector to a narrower set of people, select a custom role and leave the built-in group unchecked.